**Are MCP tunnels still in preview for Claude Enterprise?**

No. Anthropic announced in the Claude changelog that MCP tunnels are now generally available on Claude Enterprise. An MCP tunnel is the feature that connects Claude to MCP servers sitting inside an organization's private network. The changelog entry lists the product as Claude and the account type as Enterprise. Before general availability, tunnels existed as a research preview. General availability on Claude Enterprise comes with a limit: HIPAA-ready organizations cannot use tunnels. An organization that wants access contacts its Anthropic account team, and Anthropic points readers to the MCP tunnels docs for getting started.